**A stored Team or Enterprise login may not count**

Having a Team or Enterprise `/login` stored isn't the same as using it. If a Claude Code session authenticates with an API key or a long-lived `CLAUDE_CODE_OAUTH_TOKEN` instead, the stored login isn't its credential. That matters for installed mods, because using such a login as the session's credential is one of three triggers, alongside managed settings and a `managed-mcp.json` file. Any one of them makes Claude Code load, by default, the protection that keeps approvals from mods that aren't your organization's from overriding rules and hooks: the built-in guard.